**Q: I've read up on how Claude's thinking blocks and signatures work in general. Does any of that carry over to the old budget mode, or is it its own system?**

What you learned carries over. The budget mode, extended thinking (`thinking.type: "enabled"` with `budget_tokens` on the Messages API), is a special case of Claude's thinking feature and not a separate system. Four things work as they do for all thinking: thinking blocks, summaries, signatures and billing.

What sets extended thinking apart is the control on the request side, where you supply a token budget each time. It exists for earlier models such as Claude Haiku 4.5 and Claude Opus 4.5. It is deprecated, and Claude 4.7 and later models reject it with a 400 error.